Sam approves a test command from his phone, and ten minutes later Claude Code asks about the same command again. He wonders whether his bot should send some kind of "always allow" answer.

His bot is a Claude Code channel, an MCP server using permission relay (research preview; Team and Enterprise organizations must enable channels). The server returns a verdict as the notification `notifications/claude/channel/permission` with two fields: `request_id`, echoing the ID Claude Code issued, and `behavior`, set to `'allow'` or `'deny'`. In TypeScript, with `mcp` as his `Server` from `@modelcontextprotocol/sdk`:

```ts
await mcp.notification({
  method: 'notifications/claude/channel/permission',
  params: { request_id, behavior: 'allow' },
})
```

Allow lets that tool call proceed, and deny rejects it. Neither verdict affects future calls, so Sam's earlier yes didn't cover the second request.